If end customers may ask any question and see the reply just as Claude wrote it, Claude Platform treats the offering as promptable rather than non-promptable. Consider a product designed for accountants whose users remain free to ask about whatever they like. Its intended audience is a single profession, but the test looks at what end customers can do, and here they can ask anything. Claude Platform's name for this example is the general-purpose assistant, and it expressly includes assistants built for one profession.